**Where a Slack recap from Claude appears**

Progress updates and the final summary both show up in one place: the Slack thread where you asked. To produce them, Claude goes through the channel's or thread's history. What starts this process is a Claude Tag catch-up prompt, a normal Slack message addressed to @Claude. The condition for using one is that Claude is already in the channel where you paste it.